Async tools, the Claude Messages API feature for answering a slow call right away and sending its result later, are intended for custom tools whose running time is measured in minutes. A test run, a build, and a job on another system are typical cases. They are a poor match for a tool that returns in seconds: an ordinary tool result is simpler there, since delivering the result later usually costs an additional request and a response.